Claude Opus 5.6 is requested on the Claude API with the model ID `claude-opus-5-6`. That string takes the place of whatever ID the application sent before, whether an Opus ID (`claude-opus-5-5`, `claude-opus-5`, `claude-opus-4-8`, `claude-opus-4-7`, `claude-opus-4-6`, `claude-opus-4-5`, `claude-opus-4-1`) or a Sonnet ID (`claude-sonnet-5`, `claude-sonnet-5-5`, `claude-sonnet-5-6`). The substitution is only one part of a migration: when nothing but the ID changes, a Messages API request that succeeded on the earlier model can come back from Claude Opus 5.6 with a 400 error.